**Pattern: a tool-call dispatcher with three outcomes (Python)**

In a Claude Managed Agents session (beta), a dynamic workflow run does its work in many threads, and any of them can need your client: a custom tool, a tool confirmation, or a sandbox tool on a self-hosted sandbox. All such calls appear on the primary thread's stream, the session-level one. This sketch reads that stream; `handle_call` is your own function.

```python
TOOL_EVENTS = {"agent.tool_use", "agent.mcp_tool_use", "agent.custom_tool_use"}

for event in events:              # primary thread's stream
    if event.type in TOOL_EVENTS:
        handle_call(event)        # answers the calls that need your client
```

Nothing in the loop waits for an idle. While sibling threads keep working, the session stays `running` and sends no `session.status_idle`, so a `requires_action` signal may not come. Inside `handle_call`, address the answer with `tool_use_id` or `custom_tool_use_id` alone, and keep `session_thread_id`, which names the run's thread, for your logs.

An answer can meet three situations:

1. **The call still waits.** This is the normal case, and it might also hold after an interrupt. To cancel then, deny a call that asks for confirmation, or send an allowed custom tool call a result with `is_error` set to `true` and a text in `content` that says why.
2. **The call is void and you send a tool result.** A call becomes void once the run finishes with that thread or ends. The server writes no result for it and can reject yours with a 400.
3. **The call is void and you send a confirmation.** A late confirmation returns 200, so that status is no evidence that the tool ran. Record it as "confirmation sent", not "executed".